**How do I confirm a Claude Managed Agents webhook request is authentic? Do I need to write the signature check by hand?**

In most SDKs you don't. Every delivery from Claude Managed Agents webhooks (beta) includes three headers: `webhook-id`, `webhook-timestamp`, and `webhook-signature`. All SDKs except C# have a helper that verifies the signature and parses the event in a single step. It is named `unwrap()` in most languages, `Unwrap()` in Go, and `verify()` in Rust.

The helper reports an error in two situations: the signature is invalid, or the payload is more than 5 minutes old. For verification, set the `ANTHROPIC_WEBHOOK_SIGNING_KEY` environment variable to the `whsec_`-prefixed signing secret that the Claude Console shows when you create the endpoint.